**Retrying a connection doesn't bring back Claude's sign-up offer**

Say a connection attempt failed and your connector's button in Claude now shows **Re-authorize** or **Reconnect**. With either label showing, no sign-up offer appears. Someone who finished signing in to your product earlier and still has the connector gets no offer either, and the way back for that person is to remove the connector and re-add it. The offer is the **Continue with Claude** dialog box, which belongs to sign-up from your connector (beta).